**User profiles on Claude: definition**

A user profile is how a platform that builds products on Claude assigns an opaque identifier to each of its end customers. Opaque means that the ID contains no customer details. Once a customer has a profile, the platform sends that profile's ID with every request it makes to Claude for that customer. The ID identifies the customer being served and is sent consistently across all of that customer's requests.